Thirteen Claude models can take a new system instruction inside the `messages` array when called through the Google-managed offering on Google Cloud. By family, they are Claude Fable 5.2, 5.1 and 5; Claude Mythos 5.2, 5.1 and 5; Claude Opus 5.6, 5.5, 5 and 4.8; Claude Sonnet 5.6 and 5.5; and Claude Haiku 5.5. This is the Messages API coverage of mid-conversation system messages on Claude Models on Google Cloud (Google managed).